Overnight, a grant-writing assistant's server restarts. It rebuilds each open conversation from a tidy database of user text and reply text, and regenerates the system prompt from a template. In the morning some writers hit 400 errors on their next message.

The Claude API treats a resumed conversation as just the next request. On models with preserved thinking, such as Claude Opus 5.5, a difference in the system prompt, the tools, or an earlier message can invalidate the thinking after it, and the request then fails the prefix check. So `system`, `tools`, and the earlier `messages` need the same values they had before the restart. The fix is to persist what the app sent and what it received, including each response's whole `content` array with thinking blocks whose text is empty, and to replay exactly that.